**`thinking: {type: "enabled"}` with a token budget fails on Claude Sonnet 5**

The following Claude API setting requests manual extended thinking, where the caller supplies a thinking budget of `N` tokens:

```text
thinking: {type: "enabled", budget_tokens: N}
```

Claude Sonnet 5 rejects it with a 400 error. The feature was marked deprecated on Claude Sonnet 4.6, and Claude Sonnet 5 drops it altogether. Its replacement is adaptive thinking, which is on by default for Claude Sonnet 5, combined with the effort parameter, which trades intelligence against token spend.